A 400 error on a Messages API request that includes the web fetch tool can mean that an organization admin has disabled web fetch. Under the same setting, an agent in a Claude Managed Agents session receives an error result from its `web_fetch` calls. The switch is on the Capabilities page of the Claude Console, where admins who leave web fetch enabled can also define its allowed or blocked domains.